# Configuration sketch: memory for a long-running build agent

**Goal.** An agent on the Claude Messages API builds a bus-timetable website over several long sessions. It uses the memory tool, available on every model, whose file operations Claude requests and our handler runs against our storage under `/memories`.

**Within a session.** We pair memory with compaction, the server-side feature that summarizes the conversation automatically as it nears the context window limit. Compaction keeps the active context small and spares us client-side bookkeeping. Anything that must survive summarization goes into memory.

**First session.** This is the initializer: it prepares the memory files before substantive work begins. It records a feature checklist that sets the scope, a progress log of what is done and what comes next, and a pointer to any startup or initialization script. File names here are our own choice.

```json
{
  "command": "create",
  "path": "/memories/features.txt",
  "file_text": "[ ] Route search\n[ ] Stop detail page\n[ ] Saved journeys\n"
}
```

**Completion rule.** The agent takes one feature at a time. A box is ticked only after end-to-end verification confirms that the feature works, never merely because the code has been written. That discipline keeps the progress log accurate across sessions.

```json
{
  "command": "str_replace",
  "path": "/memories/features.txt",
  "old_str": "[ ] Route search",
  "new_str": "[x] Route search"
}
```

**Growth limits.** A progress log gains entries every session. Because our application performs the writes, it tracks file sizes and caps how large a file can grow. We also take the optional step of limiting how many characters `view` returns, and Claude pages through the rest with `view_range`.